**The price of a homemade summary**

Replacing early turns with a summary your code produced changes what precedes everything you kept, and so does deleting those turns outright. Claude models with preserved thinking treat the kept turns' thinking as invalid after that. A second trim invalidates the kept thinking once more, as does a third, which is the reason to favor a few large cuts over frequent small ones. After each cut, either strip the thinking from the surviving turns or send `"drop_block"` to the Claude API.